Sealed Safety Data, the encrypted prompts, responses, and model reasoning in Enterprise Frontier Safeguards (in beta), has no fallback location when a write to your customer-owned bucket fails. Anthropic retries the write for a limited time and doesn't send the data to Anthropic-managed storage instead. Because Anthropic deletes data that hasn't reached your bucket, tell your Anthropic account team as soon as you notice a failure.